`input_transformations` is a top-level field in the Claude Messages API response body, a sibling of `usage`. It is the contractual report for preserved thinking, the check that replayed `thinking` blocks still match the conversation and model that produced them. The field is a beta feature. Every response from a thinking-capable model includes it when the request carries this header:

```http
anthropic-beta: thinking-binding-controls-2026-08-01
```

Requests without the header get no such field, and any dropped blocks go unreported.